Data isolation, security controls and administrative oversight were areas where Thomson Reuters gained confidence in its internal AI tooling, by the account of CTO Joel Hron. He told Anthropic that a global enterprise environment needs a certain security posture, administrative controls and reliability, and that the company found these in one product it uses across its teams: Claude Enterprise.